`default_installation_preference`, `source` and `sync_status` are three plugin marketplace fields in the Plugins API (Claude Enterprise only) whose lists of named values are not closed. They hold, in order, the setting for Plugins lacking their own, the origin of the marketplace's Plugins, and the latest synchronization outcome. For each of them, a value that the API does not yet name is returned as stored, so a response from `GET /v1/organizations/plugin_marketplaces` can include values outside those lists.